Tom manages a customer support team and is writing down his weekly escalation review so that Claude Cowork can run it. His first draft is one line: "Summarize the escalations nicely." He isn't sure where this text belongs or how much detail it needs.

In Claude Cowork, a repeatable process is packaged as a skill, a folder of files that teaches Claude a type of work, and its instructions live in a file named SKILL.md. That file is the brief. It tells Claude three things: what the skill does, when to use it, and how to do it.

The standard for detail is a runbook for a new colleague. Tom should write SKILL.md specifically enough that a recent hire could read it and carry out the escalation review, a test that his one-line draft would not pass.